**GIS Cloud + Claude: field forms, file imports, report export? Which are supported?**

All three. Through the GIS Cloud MCP server, the component that exposes GIS Cloud tools to Claude, Claude can build Mobile Data Collection forms for field teams to fill in. Files can be imported into PostGIS tables. For reporting, Claude can generate output in two formats, PDF and Excel. The server also lets Claude manage tables, datasources and bookmarks in GIS Cloud, which covers the housekeeping around the data that forms and imports bring in.